**`cache_control` placement for a PDF (Python)**

`cache_control` is the field that caches a PDF with prompt caching, improving performance on repeated queries in the Claude Messages API. Set to `{"type": "ephemeral"}`, it belongs at the top level of the `document` block, as a sibling of `type` and `source`, and not inside `source`. The question follows in its own text block. Here `pdf_data` is the base64-encoded PDF:

```python
content = [
    {
        "type": "document",
        "source": {
            "type": "base64",
            "media_type": "application/pdf",
            "data": pdf_data,
        },
        "cache_control": {"type": "ephemeral"},
    },
    {"type": "text", "text": "What does the main chart show?"},
]
```